Planning a launch date for a Sign in with Claude app (beta)? Leave time for domain proof. When you publish, the Claude Console may ask you to add a TXT record to your domain's DNS as evidence that the domain is under your control, and that record might not take effect for up to 48 hours. To begin the wait sooner, open the OAuth app's page and find its checklist, where **Prove your domain** lets you enter the homepage and collect the record in advance.